A procurement lead comparing security vendors wants to hear, from someone who ran a model comparison, which kinds of work set one model apart. She would like the person's own words for her evaluation notes.

Anirudh Ravula, Head of AI at the cybersecurity startup Cogent, is quoted in the Cogent case study on claude.com: "Claude consistently performed best on complex, agentic workflows, especially multi-step investigations requiring policy adherence and sustained reasoning across multiple tools." The statement singles out investigations that run over many steps, must keep to policy, and require reasoning to hold across several tools. It reflects Cogent's evaluation of multiple model providers on internal security-focused benchmarks, after which Cogent put Claude Opus and Haiku models into production. The judgment is Ravula's, made on Cogent's behalf.